Before copying a troubleshooting command for an MCP tunnel in Claude Enterprise, match it to how the tunnel was deployed. On Docker Compose, change into the deployment directory of the install first. With Argo CD, Kustomize or plain `kubectl apply`, use tool-specific instructions if they exist and the Helm ones if they don't. The Helm commands, unless a step states something different, are written for `values.yaml` and an install called `mcp-tunnel`. If you named your install something else, swap your name in for `mcp-tunnel` everywhere it appears.